The advisor tool, a beta feature of the Claude API, lets an executor model consult an advisor model for guidance during generation. Its general pairing rule sets two bars: the advisor must be at least as capable as the executor, and also at least as capable as Claude Sonnet 4.6. That rule is only a general guide. Each executor model has its own exact list of accepted advisors, so check the list for the executor you plan to run.